Knowing ahead of time whether a model will work under the retention mode `none` matters on Amazon Bedrock, because that mode blocks models that would store requests or responses. In an account with zero data retention (ZDR) for end customers, check each model you use before switching, apart from Claude Fable, for which you contact your Anthropic account team and leave the mode unchanged. The check is available on `bedrock-mantle` and no other endpoint. AWS's data retention guide gives the request under "Check a model's effective mode and allowed modes".